**I'm wiring up an admin script against the Claude API and want to cap spending for my organization. Which endpoint creates a spend limit, and how do I see the ones that already exist?**

Both operations use the same path in the Claude API's beta Spend Limits endpoints, and the HTTP method decides what happens. A `POST` to `/v1/organizations/spend_limits` sets a spend limit. A `GET` to that same path lists the organization's spend limits.

```
POST /v1/organizations/spend_limits   # set a spend limit
GET  /v1/organizations/spend_limits   # list the organization's spend limits
```

These endpoints are in beta. In the API reference they are named Set Spend Limit and List Spend Limits.